**Architecture briefing: the boundaries around Claude's code execution sandbox**

Code that Claude runs with the code execution tool executes in Anthropic's sandboxed container. The tool is stable on the Claude API, Claude Platform on AWS, Claude Models on Google Cloud (Anthropic managed) and Microsoft Foundry (hosted on Anthropic). The container is a Linux-based x86_64 (AMD64) environment with Python 3.11, designed specifically for code execution. Five boundaries define what code inside it can reach.

**Network.** There is no internet access, and no outbound request is allowed. One consequence is that the set of libraries is fixed: nothing can be downloaded or installed while the code runs.

**Host and neighbors.** Each container is fully isolated from the host system and from other containers.

**Filesystem.** File access is limited to the workspace directory.

**Ownership.** A container is scoped to the workspace of the request, the same way the Files API is.

**Time.** A container expires 30 days after it was created. Inactivity doesn't end it sooner: after roughly 5 minutes without use it is checkpointed, and a request that sends its ID within the 30-day window brings it back. Responses include a top-level `container` object with an `id` and an `expires_at` timestamp, but `expires_at` is a shorter rolling value. An application that needs the 30-day date should record when the container was created.

The feature isn't eligible for zero data retention (ZDR), and container data is retained for up to 30 days.